An engineer who opens the company's own bucket may find objects from Claude traffic that cannot be read, and this is expected with Enterprise Frontier Safeguards (EFS), a beta offering. Prompts, responses, and model reasoning are written there encrypted in a format that belongs to Anthropic, and your staff are unable to read that content wherever it sits. The name for it is Sealed Safety Data. The human-readable counterpart, covering a prompt and a response, is called a Transcript.